**Q: Our gateway uses the Entra broker for Claude Desktop on 3P. Claude Code in the terminal goes through the same broker, I assume?**

It doesn't. The OS identity broker, the operating system's built-in Microsoft Entra sign-in component, isn't used by Claude Code in the terminal. If you manage Claude Code from the Enterprise Admin Console and your connection's sign-in flow is `broker`, you can turn on a switch that lets Claude Code sign in with the browser instead, while Claude Desktop continues with the broker.

Token storage differs between the two. After a brokered sign-in, Claude Desktop keeps only a reference to the account, but Claude Code signing in through the browser can store a refresh token on the computer.